**A pull request on our production MCP tunnel config (Claude Platform) adds `0.0.0.0/0` to `upstream.allowed_ips`, with the comment "harmless, traffic is tunneled anyway." Approve?**

Don't approve it. The proxy's upstream address check exists for SSRF (server-side request forgery) protection, and `0.0.0.0/0` disables that protection entirely. Avoid the value anywhere other than local testing.

Ask the author which address triggered `IP validation failed: <ip> is not a private address`. If that address is legitimate, the right change is the narrowest CIDR covering it. The list should also contain the private ranges your other upstream MCP servers use, since `allowed_ips` replaces the RFC1918 default of `10.0.0.0/8`, `172.16.0.0/12`, and `192.168.0.0/16`. MCP tunnels are a research preview feature.